One afternoon into a laundromat-availability bot, a Java developer has written more plumbing than product. The code checks why Claude stopped, calls the matching function, packages the answer, sends another request, and repeats. The bot's functions are simple lookups, and nothing special has to happen between Claude's request and the function call.

That plumbing is the manual tool-use loop in the Anthropic Java SDK: testing the stop reason against `BetaStopReason.TOOL_USE`, parsing inputs with `BetaToolUseBlock.input(Class<T>)`, and returning results with `contentAsJson(Object)`. The SDK offers an alternative, the tool runner, which runs the tools and sends their results to Claude on the application's behalf.

The choice depends on control. A developer who needs custom control over tool execution writes the loop by hand. One who does not, like the author of this bot, can drop the loop and use the tool runner.